Ravi has just added two read-only lookups to `mcp_server.py`, his Python Model Context Protocol (MCP) server for a warehouse's product sheets. The client app is another team's work and is weeks away, so he was about to write a throwaway client only to check that the lookups respond.

The MCP Inspector makes that unnecessary. It is a tool with a web interface that can test MCP resources, the data a server exposes at URIs. Ravi starts his server with:

```
uv run mcp dev mcp_server.py
```

He then navigates to the web interface. From there he can click any of his resources to test it and see the exact response structure that the server returns.